**Q: Does someone count as an "active user" in Claude for Government Analytics just by opening the app?**

No. In the **Active users** section of the **Analytics** page, a user is active only if Claude answered them at least once in the period. Someone who opened Claude Desktop and never got an answer is left out.

The section counts distinct people, so a person who received fifty answers is still one user. It reports daily, weekly, and monthly active users over fixed periods, and it covers one kind of seat tier at a time. The **Members with usage** tile on the beta **Breakdown** tab does include members who only opened Claude Desktop, so the two counts can differ.